# How to Build a Zoom Contact Center App That Handles Context Switches

These steps follow the pattern recommended by the Zoom plugin for Claude in its guide "Contact Center App Lifecycle and Context Switching." An engagement is what an agent switches between in Zoom Contact Center, and a context switch is the move from one engagement to another.

## Before starting

The guide calls for two of the plugin's skills in every case, `contact-center` and `zoom-apps-sdk`. Add `zoom-oauth` if backend identity mapping is required.

## Steps

1. Configure the SDK with engagement capabilities.
2. Query the initial context and status.
3. Subscribe to the events for engagement context changes and engagement status changes.
4. Store drafts and workflow state by `engagementId`.
5. When the context switches, load the state that belongs to the target engagement.
6. When an engagement reaches its end state, finalize or clear the data for that engagement.

Steps 1 to 3 are setup work, and steps 4 to 6 govern how the app keeps, loads and disposes of data.

## Two checks on the result

Check the timing of step 3. The guide lists late event subscription, meaning a subscription made after user interaction has started, as a failure mode to avoid. The subscriptions should be in place before the agent begins working in the app.

Next, check the storage from step 4. A single shared draft object for all engagements is another failure mode on the guide's list. Each draft should be kept under the `engagementId` of the engagement it was written for.